**Why a tool list may be accepted by one Claude C# call and questioned in another**

A developer prepares tools for `client.Messages.Create`, then hands them to the token counting call, and the compiler objects. The explanation lies in the Claude API C# SDK's types. Message creation describes its tools with the union `ToolUnion`, while token counting has a union of its own. Nothing has to be memorized about when the two clash, since the compiler reports it in the cases that matter. The type expected on the counting side, by the `Tools` property of `MessageCountTokensParams`, is `MessageCountTokensTool`.